Thinking blocks produced by Claude Mythos 5.2 (`claude-mythos-5-2`) are tied to an account. When a request includes blocks that some other account generated, the API drops them. This affects any system that stores conversations and replays them later through a different account. Each stored conversation should be sent through the account that originally produced it, or through an account linked to that one.